A policy check that treats every governed request alike, whichever Claude product a member uses, is possible when the check happens on Anthropic's side and not on the client. A Claude Enterprise organization gets this with no deployment to user devices: once the request has left the client, and before the model runs, Anthropic's servers consult the organization's AI security server for an allow or deny verdict. This is how Inference hooks work. The beta file checks share the server-side location but are narrower, covering only some claude.ai uploads.